**After a responsive refactor I always worry about regressions. How did Claude Code check its own work in Anthropic's example?**

There were two stages of checking in the example dashboard refactor from Anthropic's article "Build responsive web layouts" (October 10, 2025). First, Claude Code tested the updated styles at viewport sizes of 320px and 512px, confirming that there was no horizontal overflow and that the layout responded correctly at each breakpoint.

Second, it generated a Playwright test suite that validates responsive behavior across real device sizes: iPhone SE, iPhone 12, iPad, iPad Pro and Desktop. The article gave the purpose of that suite as preventing future regressions.